# Decision Guide: Does the Ex Parte Connector Fit the Job?

The Ex Parte connector brings Ex Parte's U.S. patent litigation research into Claude. These questions, answered from its Claude marketplace listing, help decide whether it suits a piece of work.

**Is the right account in place?** The connector is used with an Ex Parte Enterprise account. That account also needs MCP enabled, so confirm both points first.

**Does the work involve reading filings closely?** If so, it matches what the connector offers. Users can get source documents in Claude and read passages that come with page references. Supported scanned-page images can be inspected, and longer source text can be continued in sections. Among the connector's tools are `download_document`, `load_context`, `read_context` and `read_context_file_page`, along with `bookmark_status`.

**Must a particular document be reachable?** Access is conditional, because record permissions and document availability apply.

**Is the original document needed?** Originals can be opened through Ex Parte links.

**Does the task call for an analytical report?** The answer turns on whether the report already exists. An existing analytical report can be reviewed alongside the filings. A new one is out of scope, since the connector reads existing reports and does not generate new ones.

**Does the task depend on court dockets being refreshed automatically?** The connector does not automatically update court dockets, so a task built on that expectation does not fit it.